A rule for all tools plus exceptions for a few is the pattern for configuring built-in tools in Claude Managed Agents. The shared rule, shaped `{"enabled": bool, "permission_policy": {...}}`, goes in `default_config`. The exceptions are entries in the `configs` array, like the two shown here. Both fields may be left out of `agent_toolset_20260401`, whose sole required field is `type`.

```json
"configs": [
  { "name": "bash", "permission_policy": { "type": "always_ask" } },
  { "name": "web_search", "enabled": false }
]
```